# Controlling whether Claude prompts show up in traces

To decide whether the prompts sent to Claude and the responses it returns are recorded in OpenTelemetry spans, you make the choice in two kinds of places. For traces exported by the Claude API, you pick it per destination at the time you add that destination. For traces emitted from your application, you pick it per client while configuring the Anthropic SDK. The setting is called the content mode, and its two values are Metadata only and Full content.